**`OnPreviewVideo`: showing Zoom preview frames in WinForms**

`OnPreviewVideo` is the C# handler for preview frames in the Zoom plugin's Zoom Video SDK WinForms example. Frame events must be marshaled to the UI thread, so the handler checks `InvokeRequired`. If that is true, it re-invokes itself with `BeginInvoke` and returns. On the UI thread it disposes the previous image and assigns the new frame to the PictureBox.

```csharp
private void OnPreviewVideo(object sender, VideoFrameEventArgs e) {
    // Must marshal to UI thread
    if (InvokeRequired) {
        BeginInvoke(new Action(() => OnPreviewVideo(sender, e)));
        return;
    }
    
    // Display bitmap in PictureBox
    _selfVideoPanel.Image?.Dispose();
    _selfVideoPanel.Image = e.Frame;
}
```